A Security posture attestation in claude.ai outlasts the account of the person who made it. The attestation records an organization's standing on a security control, and its fields normally include the attesting account. When that account is deleted, Anthropic keeps the fields without the person's account. The comment, which is the written answer saved with the attestation, is also kept.